**Q: Where's the list of OpenTelemetry metric names for the Claude Agent SDK? I'm building dashboards and can only find the Claude Code ones.**

The Claude Code list is the one to use. The Claude Code Monitoring reference documents metric names, event names, and attributes, and the Claude Agent SDK emits the same data. The reason is architectural: the SDK runs the Claude Code CLI as a child process, and that CLI is what produces and exports the telemetry. An agent started through the Python or TypeScript SDK therefore reports the names and attributes that you find in the Monitoring reference, and you can build your dashboard queries from it.